Sunday evenings, Fatima reruns her review of upcoming renewals by hand so it is fresh for the Monday forecast call. Risk shifts from week to week, and she mainly wants to hear about accounts that got worse.

A scheduled task in Claude Cowork takes this over. She can create one in two ways: type `/schedule` in the prompt, or open Scheduled in the Cowork sidebar. In the prompt she enters:

```
/schedule Every Monday at 7am, rerun the renewal risk audit on the current 90-day book, refresh the artifact, and DM me any account that moved to red since last week.
```

Each Monday at 7:00am, the task rescores the 90-day renewal book on usage, sentiment, and open commitments, refreshes the artifact that leadership opens by link, and sends her a direct message with the new reds.